**Design note: one assistant, several document Skills**

**Context.** An internal assistant built on the beta Claude API with the Anthropic Python SDK may be asked for a spreadsheet, a slide deck or a PDF. Skills, which are packages of instructions, code and resources that Claude loads on demand, cover each format. The reasoning relies on the Claude Cookbook Skills tutorial of October 14, 2025.

**Decision.** Every `client.beta.messages.create()` request lists all three Anthropic-managed skills in `container`:

```python
container={
    "skills": [
        {"type": "anthropic", "skill_id": "xlsx", "version": "latest"},
        {"type": "anthropic", "skill_id": "pptx", "version": "latest"},
        {"type": "anthropic", "skill_id": "pdf", "version": "latest"},
    ]
}
```

**Why the prompt stays small.** An attached skill is charged only for its metadata, meaning its name plus its description, up to the moment it is used. A request for a spreadsheet therefore pays just the metadata for the PowerPoint and PDF skills.

**Why Skills suit this assistant.** Skills include helper scripts already known to work. Claude can follow those proven patterns and avoid generating the code from scratch, which saves time, improves reliability and makes results more consistent and professional.

**Inspecting the metadata.** The team can read a skill's name and description by retrieving its version details. The client must send the `anthropic-beta: skills-2025-10-02` header:

```python
client_with_skills_beta = Anthropic(
    api_key=API_KEY, default_headers={"anthropic-beta": "skills-2025-10-02"}
)
for skill in client_with_skills_beta.beta.skills.list(source="anthropic").data:
    version_info = client_with_skills_beta.beta.skills.versions.retrieve(
        skill_id=skill.id, version=skill.latest_version
    )
    print(version_info.name, version_info.description)
```